Annotation artifacts, as described in the audit guide of Anthropic's eval-audit-and-sweep skill, are surface patterns that let a trivial baseline score well on an eval without solving the task. The guide has Claude ask whether the answer can be guessed from a question's length, its keywords or the ordering of multiple-choice options alone. Its rule is that when a no-op or majority-class baseline scores well above chance, the eval is at least partly measuring the artifact.